**I'm building a long-running agent in Python and want it to remember things, reason before answering, and trim old context. Can one Claude API request do all three?**

Yes. The Claude Cookbook tutorial on memory and context management, written for Claude Sonnet 4.6 and dated May 22, 2025, combined the memory tool, extended thinking and context editing (automatic clearing of older context) in one Python SDK call:

```python
response = client.beta.messages.create(
    betas=["context-management-2025-06-27"],
    model="claude-sonnet-4-6",
    messages=messages,
    tools=[{"type": "memory_20250818", "name": "memory"}],
    thinking={"type": "enabled", "budget_tokens": 10000},
    context_management={"edits": [...]},
    # plus max_tokens
)
```

The `edits` list holds your clearing strategies. The call goes through `client.beta.messages.create`, and the tutorial described memory and context management as in beta, with the `context-management-2025-06-27` beta flag as required.